**Restricting web fetches and uploads to claude.ai from Claude Code**

Two kinds of Claude Code tool can carry session content off the machine: WebFetch, and tools like Artifact that upload to claude.ai. An auditor finds both in the OpenTelemetry events `tool_decision` and `tool_result`. An administrator restricts them in managed settings with one shared key and one key specific to each path. Uploads to claude.ai use `enableArtifact`, WebFetch uses `allowManagedPermissionRulesOnly`, and the key common to both is `permissions.deny`.